An MCP server you added on your laptop can be missing from a Claude Code cloud session because its definition sits in `~/.claude.json`, a file on your machine that the cloud clone doesn't contain. Servers land there when added at the user scope or at the local scope, which is the default. The definition needs to be in the repository's `.mcp.json` and committed. The command that writes that file is `claude mcp add --scope project`, run from the repository root. Single-repository sessions then load it, apart from Claude Tag sessions, project cloud threads, PR Steward sessions and Approvals classifier runs.